**Staying on an older model with a bigger window**

Darius, a freelance game developer, pinned Claude Code to Opus 4.6 for a project and pays through the API. A colleague on Opus 5.6 fits far more of the codebase into one session, and Darius asks whether he must change models to match.

He can stay where he is. Opus 4.6 and Sonnet 4.6 can reach a 1 million token context window in Claude Code, but only through their `[1m]` variant, selected by adding that suffix to the model name. Whether someone can use the variant depends on their plan. API and pay-as-you-go users like Darius have full access to the 1M variant of both models, so he types:

```text
/model claude-opus-4-6[1m]
```

Subscribers face different rules: Opus 4.6 with 1M needs usage credits on Pro, and Sonnet 4.6 with 1M needs them on every subscription plan.